Denying long-term bearer tokens on a single Amazon Bedrock endpoint leaves the other endpoint uncovered. The same token (an Amazon Bedrock API key, usable for calling Claude) is accepted by both, and IAM names them separately:

| Endpoint | Action | Condition key |
| --- | --- | --- |
| `bedrock-mantle` | `bedrock-mantle:CallWithBearerToken` | `bedrock-mantle:bearerTokenType` |
| `bedrock-runtime` | `bedrock:CallWithBearerToken` | `bedrock:bearerTokenType` |

Full coverage takes a Deny statement per row. Even then, generation of long-term tokens isn't stopped, because this policy acts on use alone.